Guessing by pattern, a developer on a gym chain's class-scheduling agent assumed that each stored credential in their older Kubernetes cluster simply swaps "server" for "onprem" in its name. Two lookups worked, and the third, `cma-onprem-keys`, came back empty.

The cluster runs self-hosted Claude Managed Agents, was first installed at 0.15.0 or earlier, and has `earlierNames: true` in the server values file, which preserves earlier object names across upgrades. Under that setting the three Secrets are named as follows:

- The database password is in `cma-onprem-db`, documented as `cma-server-db`.
- The inference provider's credential is in `cma-onprem-upstream`, documented as `cma-server-upstream`.
- The server API key and encryption key are in `cma-onprem-server`, documented as `cma-server-keys`.

The third Secret breaks the pattern: the earlier name for `cma-server-keys` is `cma-onprem-server`. Any documented command that mentions one of these Secrets needs the earlier name on this cluster.